**Scheduling verification before any event exists**

A team that schedules verification right after Access Transparency is enabled may find each run ending unfinished. The organization's transparency log (beta) does not exist until Anthropic records a first Access Transparency event, so all of its endpoints answer `404`, and `axt-verify` reports exit status `3`. Watch the Activity Feed for the first such event. Should `404` responses continue more than a few days beyond it, escalate; the presence or absence of `transparency_log_leaf_index` on that event makes no difference.